A smart-aquarium controller gives Claude functions to read sensors and operate pumps. When an owner asks for the temperature in three tanks, the readings are independent and could be requested together. A water change is different: the drain must finish before the refill starts. The developer has tried steering both cases with extra sentences in the prompt.

The Claude Platform topic that matches is parallel tool use, which covers Claude's parallel tool calls. A developer can enable these calls and can also disable them, so the choice can follow the job. For the status check, enabling them suits three unrelated readings. For the water change, disabling them suits steps that depend on order.

Parallel tool use also covers how parallel calls are formatted, and Anthropic provides message-history guidance and troubleshooting for it, which the developer consults when wiring up the multi-tank check.